**Pull request: take credentials out of the sandbox image**

*Component:* self-hosted sandbox and worker for Claude Managed Agents (beta), Claude API.

```diff
- ENV ANTHROPIC_ENVIRONMENT_KEY=<key value>
- USER root
+ USER sandbox
```

**Why**

The image carried the environment service key, `ANTHROPIC_ENVIRONMENT_KEY`. This key lets its holder poll our environment's work queue and submit results to sessions, and its scope is that one environment's queue. It belongs in a secrets manager. Moving it to an environment file would repeat the mistake in another place. Anthropic does not inspect or verify sandbox images, so no outside review would have flagged this.

**What changes**

- The key leaves the image and is stored in the secrets manager.
- The sandbox process stops running as root.
- Deployment settings add a read-only root filesystem and drop unnecessary Linux capabilities.

**Before merging**

Many people could pull the old image, so we treat the key as possibly exposed. Rotation is our responsibility and is happening now instead of after the merge.

**Note for the memory store work**

A reviewer asked whether the sandbox needs the environment key to reach memory stores. It does not, and the key would fail there, because the memory store endpoints reject it. They require the per-session `secret` (`Secret` in the C# and Go SDKs) that a claimed work item can carry, which the worker uses in place of the environment key. That value has its own handling rules: pass it only into the sandbox serving that session, keep it away from images and shared volumes, and never write it to a log.